After changing the script that prepares her shell, Amara gets a complaint from Claude Code about one of the values it inherited. The value looks ordinary when she prints it.

The message has this form:

```
Environment variable <name> contains null bytes
```

A null byte is the character written `\0`. Claude Code names the environment variable that holds it, so Amara knows which value to examine. The fix has two steps, in order: remove the null bytes from the variable's value, then restart Claude Code. She corrects the line in her setup script that produces the value, quits Claude Code, and starts it again with the cleaned variable. A similar message, `CLAUDE_ENV_FILE (<path>) contains null bytes`, is a separate error that names a file path.